**Mapping user profiles to customer teams**

User profiles, the developer's records for customers, follow the customer's Claude organizations in Linked billing (beta on the Claude API). The organization that gets linked is whichever one the customer selects when approving the app, so the developer asks how the customer's teams use Claude organizations:

- If several teams share one Claude organization, one profile serves all of the teams.
- If each team has its own Claude organization, each organization gets its own profile.